**Q: Do I have to learn React to build an MCP App? My team uses Svelte, and honestly I'd prefer plain JavaScript.**

React is not required. MCP Apps, the interactive HTML interfaces that Model Context Protocol servers render in a chat, rest on standard web primitives, so any framework works, and so does no framework. The modelcontextprotocol/ext-apps repository has starter templates for six choices:

- React: `basic-server-react`
- Vue: `basic-server-vue`
- Svelte: `basic-server-svelte`
- Preact: `basic-server-preact`
- Solid: `basic-server-solid`
- vanilla JavaScript: `basic-server-vanillajs`

The templates demonstrate recommended patterns for each framework. They are examples and not requirements, so you can pick whatever suits your use case.